"Write this formula" and "Fix with Claude" are in-sheet options in Claude Sheets, Claude's built-in spreadsheet (beta on Pro, Max, Ultra, Team, and Enterprise plans), for anyone who can edit the sheet. Type = in a cell, describe what you want, and select "Write this formula"; something simple like "=sum B2 to B5" may appear right away for you to select. On a cell showing an error, select "Fix with Claude." Then choose "Keep" or "Discard." If "Ask Claude to fix" appears instead, it opens the chat. Claude's work counts toward usage limits.